**Block automatic updates** is the Claude for Government Config page setting that an agency uses, together with the `disableAutoUpdates` profile key, to stop Claude Desktop from updating itself on macOS and Windows. A tenant administrator should turn it on and lock it. Locking means that no level below the tenant administrator's can turn updates back on. An organization owner is able to turn the setting on for their own organization, but cannot lock it.